**What the memory tool description tells Claude about `view`**

The tool description for `memory_20250818`, the Claude API memory tool on Claude 4 and later models, makes two statements about `view` that affect handler design. It says the command displays image files with the extensions `.jpg`, `.jpeg` and `.png`. It also says the text view is truncated for files longer than 16,000 characters. Your handler should therefore expect `view` calls on image paths, as well as follow-up calls that use `view_range` to read specific lines of a long file.